To influence token use in a Claude Enterprise organization on usage-based billing, an Owner or Primary Owner can choose how much effort new conversations begin with and place a ceiling on how high members may go. Token consumption rises at the higher settings and is smaller at the lower ones. Both the starting value and the maximum belong to the control known as effort level.